**Two tool calls in a response that forced only one tool**

An extra `tool_use` block can show up in a Claude API response even though the request required a single named tool. Claude Haiku 5.5 did this with a math-like tweet about adopting two more cats: it returned the required `print_sentiment_scores` call and a parallel `calculator` call. This is how `tool_choice` of type `tool` works, since it ensures the named tool is called without excluding the others in the `tools` list. Adding `disable_parallel_tool_use=True` inside `tool_choice` limits the turn to exactly one call. Forced tool choice itself yields a 400 error on Claude Opus 5.5, Claude Sonnet 5.5 and Claude Fable 5.1.